A stock photo agency has a PHP job that sends thousands of keyword-writing requests to Claude together. The team wants to try a beta feature in that job, and the developer expects to relearn every method name for the experimental version.

Very little changes. For beta features with the Message Batches API, the Claude PHP SDK offers the namespace `->beta->messages->batches`, and its names match those of `->messages->batches`. The addition is a `betas:` argument, which both `create()` and `resultsStream()` take:

```php
$batch = $client->beta->messages->batches->create(requests: $requests, betas: $betas);

// after processingStatus === 'ended'
foreach ($client->beta->messages->batches->resultsStream($batch->id, betas: $betas) as $entry) {
    echo $entry->customID, "\n";
}
```

Here `$requests` holds the batch's requests and `$betas` holds the betas that the team has chosen. The existing rules carry over: each request's ID key is `customID` or `custom_id`, and results are read through `resultsStream()`.